While reading a transcript, a developer finds her server's download folder path in the conversation with Claude. Her browser code had passed a caught exception along with `str(exc)`.

In the Anthropic Python SDK's beta browser toolset (`browser_toolset_20260801`), when a member tool raises `ToolError` or any other exception, the model reads its text unredacted and the run continues. Her driver must keep paths and URLs out of that text and use fixed phrases, never `str(exc)`. The same rule covers `download_failed.error`, the error text of a failed download.

```py
from anthropic.tools import ToolError

def left_click(self, context, input) -> None:
    try:
        self.backend.click(input.target, input.tab_id)
    except Exception:
        raise ToolError("The click failed.")
```

Here `self.backend` is her own browser client. One exception behaves differently: a `ToolsetUsageError` signals a mistake in her code or options, and it propagates and stops the run.